Some support questions have answers that must be current at the moment of asking, such as the balance on an account or the details of a policy. A Claude chatbot that relies on Retrieval Augmented Generation (RAG) built on embeddings falls short here. Accurate, real-time responses come from tool use, in which Claude signals that the application should run a tool with the arguments that Claude specifies.